Prompt cache reads on Claude Platform are priced as a share of a model's base input price, and the share depends on the model. It is 2.5% on Claude Fable 5.2, Claude Mythos 5.2, Claude Fable 5.1, and Claude Mythos 5.1. It is 5% on Claude Opus 5.6, Claude Opus 5.5, Claude Sonnet 5.6, and Claude Sonnet 5.5. Other models, such as Claude Opus 4.7, charge 10% of base input.